**We regenerated the GitHub token that a long-running Claude Managed Agents session uses for its mounted repo. How do I hand the session the new one, and which ID does the call want?**

Update the repository resource in place. In the TypeScript SDK's beta namespace:

```ts
await client.beta.sessions.resources.update(resource_id, {
  session_id: session.id,
  authorization_token: process.env.GITHUB_TOKEN,
});
```

The first argument is the `id` of the `github_repository` resource, not the session ID; the session ID goes in `session_id`. That resource `id` is returned when the session is created, and `resources.list()` returns it too if you didn't save it. The session keeps running through the rotation. Swapping the token this way is different from changing which repositories are mounted, which does require creating a new session.